Predicate device safety data can support a 510(k) pathway device, provided the protocol justifies a similar safety profile. Device class also signals how a study is likely to be treated: Class I is usually exempt unless it is Significant Risk, Class II may be Significant Risk or Non-Significant Risk, and Class III is usually Significant Risk and needs premarket approval (PMA). Anthropic's clinical-trial-protocol skill in the anthropics/healthcare GitHub repository sets out these points for the device part of protocol Section 10.6.